Structure & Identity, Access, Governance, Spend and Visibility are the five decisions an organization works through in Claude Academy's training on rolling out Claude Enterprise. The outcome is a rollout plan that records each choice and stays with the organization. The 2.5-hour course, with 14 lessons and 1 quiz, is titled "Deploying Claude Enterprise with confidence: The five decisions that shape your rollout".